A developer tuning a Claude-powered subtitle proofreader keeps his progress in his head and in one long chat, planning to write everything up when the work is finished. He has to stop midweek and wonders how a fresh session could continue.

An eval hill-climbing loop, which changes the app and re-scores it in rounds, should write its state after every round and never wait for the end. A new session then reads `_state.json` and the per-round `vN/` directories and resumes exactly where the interrupted one stopped.

Scores alone may not be enough. If the proposer/analyzer, the part that reads failures and suggests changes, runs as its own long-lived session, its working artifacts belong under the flow directory as well. Those are the traces and scores it was handed and its rationale for each change. With them saved, the proposer can be reconstructed too.